An admin screen for a dental-supply ordering agent has an edit form: it loads one group of stored logins, shows its details, and saves changes. Out of REST habit, the developer wired the save button to `PATCH`, then wondered whether it should be `PUT`.

The documented method is neither of those. In Claude Managed Agents (beta), the group is a vault, which stores credentials that Anthropic manages for the developer, and one path serves both reading and updating it:

```
GET  /v1/vaults/{vault_id}    GetVault: read the vault's details
POST /v1/vaults/{vault_id}    UpdateVault: update the vault
```

The form loads with `GET` and saves with `POST` to the same URL. Both requests include `anthropic-version`, an API key and `anthropic-beta: managed-agents-2026-04-01`. The Python and TypeScript SDKs expose the pair as `client.beta.vaults.retrieve` and `client.beta.vaults.update`.